A weekly digest of regulatory changes, moving to daily if the regulatory environment is active, is the default scheduled output of Anthropic's regulatory-legal plugin in claude-for-legal. The plugin distinguishes skills that run on invocation, for working a matter, from agents that run on a schedule, for what moves while the user isn't looking. The digest comes from an agent that monitors the feeds, applies the materiality threshold learned in the first-run cold-start interview and flags changes against the policy library. That agent is reg-change-monitor.